An observability engineer uses Claude Code's beta tracing to debug slow sessions. After upgrading to 2.1.101, he finds that some detail he used to see in his traces is gone, and he wants it back.

Claude Code 2.1.101 changed beta tracing so that sensitive span attributes are no longer emitted unless opted in. A span is one unit of work in a trace, and its attributes are the values attached to it. Beta tracing now honors three environment variables:

```
OTEL_LOG_USER_PROMPTS
OTEL_LOG_TOOL_DETAILS
OTEL_LOG_TOOL_CONTENT
```

These variables are how he opts in. Their names refer to user prompts, tool details and tool content. He enables the ones that match what he needs for debugging, and without opting in, the sensitive attributes stay out of the spans.